**Skipping the beta opt-in on one Sonnet model**

Reading Claude's notes between tool calls, cleanly identified as such, normally means sending the `thinking-display-updates-2026-08-18` beta to the Claude API. A project running on Claude Sonnet 5.5 has a second option that involves no beta at all. Under it, reasoning blocks are absent from responses, and each `thinking` block containing text can be shown as a progress update, the platform's name for those notes. The option is the thinking setting `type: "between_tools"`.